# Pairing session: "What exactly runs on my laptop?"

Two developers are reading `run_bash` in Anthropic's Python orchestration mode example, a Claude API agent whose parallel subagents request shell commands through the `bash_20250124` tool.

```python
without_keys = ["env", "-u", "ANTHROPIC_API_KEY", "-u", "ANTHROPIC_AUTH_TOKEN"]
try:
    proc = subprocess.run(
        [*without_keys, "bash", "--norc", "-c", command],
        cwd=WORK_DIR,
        capture_output=True,
        text=True,
        errors="replace",
        timeout=BASH_TIMEOUT_SECONDS,
    )
except subprocess.TimeoutExpired:
    return f"command timed out after {BASH_TIMEOUT_SECONDS}s", True
```

**Ines:** I see no option for choosing the project. Where does `WORK_DIR` come from?

**Tomas:** From `os.getcwd()`, so you start the script inside the project. Only under `DOC_TEST_MODE`, meant for the docs harness, does it become a temporary directory with the prefix `orchestration-`, seeded with `sample.py` and deleted on exit.

**Ines:** So commands stay inside that folder?

**Tomas:** They start there. No sandbox exists, so they hold the same permissions as the process you launched. The docstring labels the function example code only.

**Ines:** Then what is `without_keys` for?

**Tomas:** It unsets both Anthropic credentials for the child process. `--norc` matters too, since `~/.bashrc` might export them again. The command's environment loses the keys, but its access stays as wide as yours.

**Ines:** Can I watch what happens?

**Tomas:** Before a command executes, stderr gets a line of the form `[bash] <command>`. That is a log, with no approval step.

**Ines:** And a failure crashes the run?

**Tomas:** It comes back as data. The second return value, `is_error`, is True after the 60-second timeout, or on a nonzero exit, where the text starts with "(exit code N)". A missing, empty or non-string `command` is rejected earlier with "bash error: no command was provided." and the same flag.